# Turning a feature wish list into Compliance API credentials

A Claude Enterprise team is building an internal tool on the Compliance API. Each wish below is matched to what it requires.

**"Show users, projects and organization settings."** A Compliance Access Key (`sk-ant-api01-...`) handles this. It is also the key for chats, files, organization metadata, the Activity Feed, and sessions in apps such as Cowork and Claude Code. The team qualifies because its organization belongs to a Claude Enterprise tenant, the only kind that can provision this key. Parts of the Safety Cases API lie outside its reach.

**"Open a flagged message."** This takes a second credential. Flagged messages are read with an access token instead of a key.

**"Start with our organization and add the others later."** Decide this now, because access is set when a key is created. A key that a primary owner or organization owner creates in claude.ai covers one organization, and a new key escapes that default only when it is created at admin.claude.com.

**"Display chat transcripts."** The scope is `read:compliance_user_data`. It opens every chat, file, project and session transcript in all organizations that the key covers, even material the primary owner has not seen, so a wider key exposes more.

**"Add a cleanup button."** The scope is `delete:compliance_user_data`, and its deletions of chats, files, projects and code artifacts are permanent.

**"Keep the key in the repo so that deployment is simple."** Declined. Compliance Access Keys, like Console Admin API keys, get the treatment given to production database credentials. They live in a secrets manager and never in source control or SIEM forwarder configuration.